**I assumed Anthropic's built-in web search was covered by the token price on the Claude API. Is that right?**

That assumption is mistaken. Web search is a server tool, one that runs on Anthropic's infrastructure, and some server tools add usage-based charges on top of tokens. The web search tool charges per search performed, and the code execution tool has usage-based rates of its own. This Python request pays for its tokens and also for any searches that run:

```python
client = anthropic.Anthropic()
response = client.messages.create(
    model="claude-opus-5-6",
    max_tokens=4096,
    tools=[{"type": "web_search_20260209", "name": "web_search"}],
    messages=[{"role": "user", "content": "What is the latest on the Mars rover?"}],
)
```